**Which value identifies the federation issuer I want to archive?**

*I'm new to workload identity federation on the Claude API. To archive an issuer, do I pass its name, like `github-actions`, or its URL?*

Neither one. The beta Archive Federation Issuer endpoint takes a single path parameter, `federation_issuer_id`, a string holding the ID of the issuer to archive. A federation issuer is an external OIDC identity provider registered with your organization, and its ID looks like `fdis_01SDCCSbTxrXDpWc1phhtcfK`. The ID goes directly into the URL:

```
POST /v1/organizations/federation_issuers/fdis_01SDCCSbTxrXDpWc1phhtcfK/archive
```

Authenticate with an OAuth access token that has the `org:admin` scope, since Admin API keys are not accepted.